**Q: My request to respond to a review case timed out and I don't know whether it went through. If I retry, will I mess something up? My retry logic might also shuffle the order of the arrays.**

Retrying is safe. With the Claude API's beta Respond to Review Case endpoint (`POST /v1/compliance/review/cases/{case_id}/respond`), only the first response to a compliance review case counts. If the case is already closed with a response that has the same field values, the API returns 200 and changes nothing. List order is ignored in that comparison, so reordered arrays still match. Keep the values themselves identical, though: a request that differs from the closed case's response gets a 400 with `case_closed` in `error.details.error_code`.